A news monitoring product compiles a morning briefing from many sources, a job that should take about fifteen minutes. The developer doesn't want a stuck job to linger all day and is thinking about writing a watchdog timer.

The briefing comes from dynamic workflows in Claude Managed Agents (beta), where the agent writes a workflow and starts a run of many agents. By default a run has a lifetime of 24 hours, and the agent can set a shorter one. The developer asks for it in the system prompt:

```text
Give the run a one-hour time limit.
```

The limit to request is a few times longer than the work should take, and it should stay under 24 hours. One hour suits a fifteen-minute briefing, while a job expected to last longer needs a proportionally larger figure.